`ant profile activate`, `--profile` and `ANTHROPIC_PROFILE` all choose a named profile (a saved Claude API login) in the Anthropic CLI, and they differ in how long the choice lasts. `ant profile activate <name>` switches the default profile for later commands. The flag, or the variable set in front of a command, applies to that command alone. `ant profile list` inspects the profiles that exist.

```sh
ant profile activate <name>                 # persistent
ant --profile <name> models list            # one-off
ANTHROPIC_PROFILE=<name> ant models list    # one-off
ant profile list
```